Omar's Claude prompt returns several fields from each project report, and he plans to have a second model check all of them because one method seems simpler.

Claude Academy's Introduction to Evals course advises splitting the work: code grades every field it can check exactly, and the LLM judge (that second model) gets only the remainder. The course's eval, a test that models take, shows this for the fictional consultancy Meridian on report r032:

- `project_id`, expected `MER-2524`: exact match in code, since an ID is right or wrong.
- `schedule_status`, expected `delayed`: exact match in code, since it can only be `on_track`, `at_risk`, or `delayed`.
- `top_risk`, a sentence about the gas company's utility relocation running four weeks late: the judge, since one risk can be worded many ways.

Omar should sort his fields likewise. When a report names no risk, `top_risk` is `null` and code checks it.